**A log dump that loses its ending**

Adaeze operates a log viewer that renders in Claude as an MCP App. She asks Claude about the final lines of a very long log, but those lines never arrived: her handler returned the entire file, about 300,000 characters.

The handler belongs to an app tool, registered in the view (the rendered UI), and its result text is limited to 100,000 characters. Past that point, Claude receives the first 100,000 characters and a line saying that the rest was removed. Moving the log into `structuredContent` doesn't help, because Claude can receive none of it when it is longer than the limit.

Adaeze changes the tool to return only the requested range of lines in a `text` block, staying under 100,000 characters. App tools aren't available in every organization or conversation.